**Rewording one line of a prompt can't matter much. Are there any numbers behind this advice?**

There is a measured example in the Claude Academy course on Claude with Google Cloud's Vertex AI. A meal plan prompt originally opened with "What should this person eat?" That line was rewritten to be clear and direct: "Generate a one-day meal plan for an athlete that meets their dietary restrictions."

The prompt's evaluation score, which reflects output quality, rose from 2.32 to 3.92. The improvement came just from restructuring the opening line. Those figures belong to that one meal plan example, and they show that a small edit to the first line can make a significant difference.